Older Claude Code builds may be missing some managed settings or may enforce them less fully than newer ones, which weakens an organization's policy. An admin can keep such builds out by making Claude Code decline to start below a chosen version, for example `"2.1.309"`. The managed key for this is `requiredMinimumVersion`. It was introduced in an early June 2026 build, so it works on that build and later ones only.